**Pasting again doesn't help**

Three times now, Grace has copied her token from a shared project document into her terminal, and three times Claude Code has refused to send the request. She is a product manager who uses Claude Code for prototypes, and her workaround is to keep retrying the paste.

Claude Code is showing her an invalid request header value error: the value contains a character that HTTP headers can't carry, usually an invisible character or stray line break picked up from a document or chat. The message names the variable or setting at fault and reports a character position, counted from one.

Grace re-sets the variable or setting that the message names. She retypes the characters around the reported position rather than pasting from the same place again. Then she confirms which credential source is active by running this inside Claude Code:

```text
/status
```